An office manager doubles as the technology person for a regional advisory firm. Any new tool lands on his desk, and he has two worries: whether it will connect to the software the firm already uses, and how much work it will be to get the team going.

Claude for Financial Advisors, Anthropic's offering that connects Claude to an advisory firm's existing tools, includes a guided setup for getting a team up and running. Anthropic's on-demand webinar "Inside Claude for Financial Advisors" covers both of his worries in one topic: which of a firm's tools connect today, and how the guided setup works. The word "today" matters, since the webinar describes the connections available when it was presented. He can compare them with the firm's CRM, custodian and portfolio reporting systems, which are among the kinds of tools Claude pulls from to prep a client review.